**Support desk FAQ: what customers ask about Linked billing**

These answers are for a support team whose product offers Linked billing, a feature of Claude Platform OAuth. The service is in beta, so its behavior can change.

*"What does linking do for my company?"*
Your company pays for the Claude usage inside our product through its own Claude organization.

*"Does any Claude organization qualify?"*
No. The organization has to be one that pays Anthropic directly. On our side, we supply the other two prerequisites: an OAuth app, which is our product's registration with Anthropic, and an identity provider that issues tokens to our back end.

*"Where do I begin?"*
Click the "Link your Claude organization" button in our product. Our back end redirects your browser to Claude's approval page on `auth.claude.com`, where you sign in and approve our app.

*"I got to the page. Why can't I approve?"*
Approval is limited to people who hold the Admin role or the Billing role in your company's Claude organization. Anyone with neither role can't approve, so ask a colleague who has one of them to start from the same button.

*"Will we be asked to approve again every month, or for every request?"*
Your company approves once. That approval creates a connection between your Claude organization and our app.

*"How long does the connection last?"*
It stays in place until one side ends it. Your company can end it, and so can we.